**Reading or changing a Google project's data controls from TypeScript**

To see or modify the data controls on a Google provider project, a program using the Anthropic TypeScript SDK needs that project's number. The number fills `{project_number}` in `/v1/organizations/providers/google/projects/{project_number}/data_controls`, where GET reads and POST writes. Either call comes back as a `BetaGoogleManagedProjectDataControls` object. The SDK exposes the pair in its beta namespace as `retrieve` (the read) and `update` (the write) on `client.beta.organization.providers.google.projects.dataControls`.

```ts
// read the current controls
client.beta.organization.providers.google.projects.dataControls.retrieve(projectNumber, { ...params })
// change them
client.beta.organization.providers.google.projects.dataControls.update(projectNumber, { ...params })
```